`anthropic.BetaAgentNewParams` and `anthropic.BetaSessionNewParams` are the two beta parameter structs of the Go SDK's MCP pattern for Claude Managed Agents, and each carries four settings. The agent struct holds `Name`, `Model`, `MCPServers` and `Tools`. The session struct holds `Agent`, `EnvironmentID`, `VaultIDs` (vaults with MCP credentials) and `AsyncTools`.

```go
agent, err := client.Beta.Agents.New(ctx, anthropic.BetaAgentNewParams{
    Name:       "GitHub Assistant",
    Model:      anthropic.BetaManagedAgentsModelConfigParams{ID: "claude-opus-5-6"},
    MCPServers: servers, // []anthropic.BetaManagedAgentsURLMCPServerParams
    Tools:      tools,   // []anthropic.BetaAgentNewParamsToolUnion
})

session, err := client.Beta.Sessions.New(ctx, anthropic.BetaSessionNewParams{
    Agent:         anthropic.BetaSessionNewParamsAgentUnion{OfString: anthropic.String(agent.ID)},
    EnvironmentID: environment.ID,
    VaultIDs:      []string{vault.ID},
    AsyncTools: anthropic.BetaManagedAgentsSessionAsyncToolsParamsUnion{
        OfEnabled: &anthropic.BetaManagedAgentsSessionAsyncToolsEnabledParams{},
    },
})
```

The agent must exist before the session call, and it is created once and then referenced by ID.